A healthy gain on the train cases paired with no movement on the held-out cases points to how the eval was split. If someone built the train slice from the worst baseline scorers before tuning their Claude API application, those cases would score higher the second time purely by chance, with or without a useful change. The held-out cases were not selected that way, so they show no such lift. The effect behind the false gain is regression to the mean.